**`claude-opus-5-6` sometimes grabs `search` from one MCP server when I wanted `lookup` from another. What drives that choice, and how do I improve it?**

When many tools are available through the MCP connector, the beta Messages API feature for remote Model Context Protocol servers, `claude-opus-5-6` selects based on tool names and descriptions. Clear, specific descriptions improve its accuracy, so spell out what `search` covers and how `lookup` differs.

If the catalog has reached dozens of tools across several servers, consider enabling `defer_loading` together with the Tool search tool. That pairing surfaces only the tools relevant to each query. In an `mcp_toolset` entry the setting looks like `"default_config": {"defer_loading": true}`.